Priya has just joined a team that resells Zoom subscriptions, and she wants one place that lists every call available for accounts, quotes, orders and invoices. The partner-built Zoom plugin in the GitHub repository anthropics/knowledge-work-plugins has such a list. Its file `skills/rest-api/references/commerce.md` describes itself as the "Authoritative endpoint inventory for Commerce" and covers the Zoom Commerce API.

The file mirrors the official Zoom API Hub OpenAPI document for this product area, published as JSON at https://developers.zoom.us/api-hub/commerce/methods/endpoints.json. Its HTTP methods and paths are generated from that document's `paths` object, so they follow what Zoom itself publishes. Priya can scan the file's tables, each giving method, endpoint, summary and operation ID, and open the JSON document when she wants the canonical version.